Six months after releasing a Claude plugin, a finance startup rebrands. Marketing asks the developer, Lucia, to make the plugin show "Spend Desk" instead of "Expense Reports", and she is about to rename it everywhere.

She should edit only `displayName` in `.claude-plugin/plugin.json`, the plugin's manifest. The `name` field is the plugin's permanent identity: people install and refer to the plugin by that value, so it should never change after release. `displayName` is the field to change for a different label.

```json
{
  "name": "expense-reports",
  "displayName": "Spend Desk"
}
```

The snippet shows only those two fields; the rest of the manifest doesn't need to change for the label, though `version` goes up with every release. For her next plugin, Lucia should choose `name` carefully before release: lowercase words joined by hyphens, specific to the product.